The JSON Web Key Set (JWKS) of a SPIFFE trust domain reaches Anthropic's Workload Identity Federation in one of two ways. With `inline` mode, you export the JWKS and register it directly with Anthropic. With `discovery` mode, the trust domain runs an OIDC discovery endpoint that Anthropic reads, and that endpoint must be at a publicly reachable HTTPS URL satisfying Anthropic's URL field constraints. One of the two is a prerequisite for authenticating SPIFFE workloads to the Claude API.